Finding the key strategic insights about a target account requires working through a large amount of information. One AI sales assistant built for that job runs on Claude, accessed through the Claude Platform, and uses the model to synthesize the material quickly. The company behind it is Tome, which Anthropic's customer case study lists under the software industry, with a small company size and a North American location.